# Checklist before the first session of a Claude Managed Agents agent

Claude Managed Agents is a hosted agent service: Anthropic runs the agent loop, and the developer writes an agent config (tools, skills, model, system prompt) that is reusable and versioned. Four items in that config are worth checking before a first test session.

**1. Are both web tools listed?** The prebuilt toolset `agent_toolset_20260401` holds eight tools: `bash`, `read`, `write`, `edit`, `glob`, `grep`, `web_fetch` and `web_search`. An entry containing nothing but the type turns on every one of them. Start with the two web tools explicitly disabled instead of trusting the API default.

**2. Is a permission policy set?** A permission policy governs whether a tool call may run. Give the toolset's `default_config` the `auto` policy, add `always_ask` to any tool whose calls a person has to review first, and keep `mcp_toolset` (the tools from MCP servers) on its default, `always_ask`.

Items 1 and 2 together produce this toolset entry:

```yaml
type: agent_toolset_20260401
default_config:
  permission_policy: {type: auto}
configs:
  - {name: web_fetch, enabled: false}
  - {name: web_search, enabled: false}
```

**3. Does the model match the difficulty?** Choose `claude-opus-5-6` unless the job is among the hardest long-horizon work, which is where Claude Fable 5.2 (`claude-fable-5-2`) belongs.

**4. Are async tools on?** The general recommendation is to enable them. With async tools the agent goes on working, and replies to messages, while its tool calls are still running. When a call waits for approval, only that call is held. The feature can add cost, and it can be switched off.